**Where the stored conversation's identifier comes from**

On the Claude Messages API, a conversation kept on the server is filed under the `id` of the response message, and what is stored includes the reply that Claude just wrote. To get that result, send a normal first request to `POST /v1/messages` with the complete `messages`, the `system` prompt and the `tools`, attach the beta header `message-threads-2026-08-12`, and include this field:

```json
"thread": {"type": "create"}
```

Such a request is the create request of a message thread (beta).